A wine shop's inventory app has two modes: a chat box where staff ask about stock, and an agent that recounts the cellar records step by step. Since the developer adopted Claude Opus 5, both feel wordier. Chat answers run long, and the agent posts a lot of text between its actions.

These are two separate tendencies of Claude Opus 5. Its default user-facing responses are longer than those of prior Opus models. In agentic sessions it narrates readily and tends to announce what it is about to do, so its output per message is often longer than prior models' output.

Each one is tuned in the prompt. For the chat box, the developer adds a short, explicit conciseness instruction. For the agent, the developer describes the cadence and shape of the updates wanted, such as one sentence before the first tool call and brief notes only on important findings.